If a later turn depends on a detail that the default summary left out, the Claude API's compaction on demand (beta) provides a fix. The developer can supply the instructions Claude follows when condensing older turns on the server. This is done by writing your own summarization prompt, which takes the place of the default one.